**Q: I'm short on time. Can Claude skip the feedback bit, commit my whole working directory and just open the StockPilot PR?**

No, the submit-solution skill rules that out on three counts. The skill is an instruction file for Claude in the GitHub repository anthropics/cwc-workshops, and it closes with a "Don't" list for StockPilot workshop submissions. Claude is not to open the pull request before the attendee has seen both the diff and the PR body. The feedback questions are not to be skipped to "save time", because, in the skill's words, "that's the point". Finally, `evals/reports/` and `.stockpilot_ids.json` must stay out of the commit. The skill's commit step adds a single file by path:

```bash
git add agent-decomposition/agents/starter/agent.py
```